Two situations lead away from the ready-made self-hosted workers for Claude Managed Agents (beta). In the first, you want more control than the `ant` CLI worker or an SDK worker gives you. In the second, you use Claude Models on Google Cloud (Anthropic managed), where your own implementation takes the place of both. Either way you write the worker yourself, and what it calls directly are the Environments Work endpoints.